A genealogy startup plans a feature that turns census records and family notes into a readable biography of an ancestor. At the kickoff meeting, someone proposes fixing the rules now: the fastest Claude model, a very short prompt and a tight cap on output, so that the demo feels instant.

On Claude Platform, the better order puts those limits second. The team should first engineer a prompt that works well without model or prompt constraints, and only afterward try latency reduction strategies. Reducing latency prematurely might prevent them from discovering what top performance looks like, which would leave no strong biography to compare the faster versions against.

Once the unconstrained prompt produces biographies they are happy with, the team can test speedups: choosing a faster model such as Claude Haiku 5.5, trimming prompt and output tokens, and streaming the response so that readers see text before it is complete.